**Viewing a remote dev server in your own browser (Claude Desktop over SSH)**

Suppose a dev server is listening on port 3000 of the remote machine in your Claude Desktop SSH session, and you want to open it in the browser on your computer. Desktop's own SSH connection has port forwarding turned off, so you forward the port yourself from a terminal on your computer. Expect no output once the connection is up, leave that terminal alone, and browse to `http://localhost:3000`. With a host named `devbox`, the forwarding is done by `ssh -N -L`:

```bash
ssh -N -L 3000:localhost:3000 devbox
```